# How to make agent view the starting screen of Claude Code

Agent view is the Claude Code screen for dispatching and monitoring background sessions, which are full conversations that run with no terminal attached. It is in research preview, so its interface and shortcuts may change. Running `claude` with no arguments normally begins a new conversation, and one setting makes it open agent view instead.

**1. Enable the setting.** Inside a regular `claude` session, run `/config` and switch on **Open agents view by default**. You can also bypass the menu and set the key in one command:

```text
/config defaultToAgentsView=true
```

**2. Restart.** Exit the session and run the bare command:

```bash
claude
```

Agent view appears where a new conversation used to. It fills the whole terminal and groups sessions by state, placing pinned sessions and those that need you at the top. Every row gives a name, the current activity and an age. The age counts from the session's creation, and once a session finishes it stays fixed at the length of the run.

**3. Reach a regular session when you want one.** With the setting on, supply a prompt on the command line:

```bash
claude "fix the login test"
```

**4. Narrow the list if it is crowded.** The default list covers every background session you have started in any project, whichever directory you launch from. For a single project, open the view explicitly:

```bash
claude agents --cwd ~/projects/my-app
```

Only sessions started under that directory are shown, including one that has since moved into a worktree under `~/projects/my-app/.claude/worktrees/`.

**5. Undo the change.** Run `/config defaultToAgentsView=false`, either in a regular session or in one that you attach to from agent view. Attaching means entering a row's full conversation.